**Go SDK, Claude in Microsoft Foundry, error says `Invalid model parameter`. What value does it want?**

It wants your deployment name. Set `Model` to that name in Go or C#, or `model` in the other SDK languages. A deployment is named after its model ID by default, for example `claude-opus-5-6` for Claude Opus 5.6, but custom deployments created in the Foundry portal can have different names, and requests must use the deployment name. After fixing the value, open the Foundry portal and confirm two things: that the deployment exists, and that it is configured correctly.